Claude with Amazon Bedrock is a course on Claude Academy, found at academy.claude.com. It opens with a course introduction, which holds the lesson "Overview of Claude Models". Eight topic sections follow in this order: Working with the API, Prompt evaluations, Prompt engineering, Tool use, Retrieval Augmented Generation, Features of Claude, Model Context Protocol and Agents. After the Agents section, the course closes with a final assessment.